Graded by Claude Opus 4.6, the answers lost 1.9 points, with a 95% interval from 0.2 to 3.7 lower. Graded by Claude Opus 5, they were 0.9 points lower, which was not a clear change. Against that possible loss stood a 43% fall in average time and a 37% fall in average cost, produced by cutting short a small number of very long questions. This was the outcome on Humanity's Last Exam of giving one Claude Opus 5.5 agent the time-matters sentence and elapsed-time clock.